Sandboxes come and go over a session's life, yet a report that the agent drafted in one turn is normally still there in a later turn. In self-hosted Claude Managed Agents on Kubernetes and Docker Compose, an idle session has its sandbox stopped, and the sandbox that follows sees the same files. The continuity comes from storage that each session has to itself: its own volume at `/workspace`, the agent's working directory. It holds for as long as that volume hasn't been removed.